Each night, a scheduled job at a community radio station asks Claude to draft tomorrow's playlist blurbs over plain HTTP. The volunteer who built it pasted a Google token into a config file. The first test passed, and later runs were no longer accepted.

Saving the token was the mistake. Raw HTTP calls to Claude Models on Google Cloud (Anthropic managed) carry an access token from Application Default Credentials (ADC), and those tokens are short-lived. Generate one at the moment it is needed and don't store it. Where the gcloud CLI is installed, one command prints a token:

```bash
TOKEN=$(gcloud auth application-default print-access-token)
```

The job should run that line on every execution and send the value in the `Authorization: Bearer` header, with no `x-api-key` header. ADC also supports other credential sources, such as a service account attached to a Google Cloud workload.